**Q: I'm guessing the job-post-builder skill grills you with a long questionnaire before it writes anything. True?**

Not in its worked example. For job-post-builder, part of Anthropic's Small Business plugin, the example has Claude confirm the hiring details it extracted from the request and then ask exactly one question before starting. With the made-up Senior Product Manager hire, the message reads:

> "Got it — hiring packet for a Senior PM on the payments team, USD 160–185k, remote-friendly NYC. One question before I start: do you have an existing job description or offer letter template I should use as the starting point, or should I build from scratch?"

That single question settles whether Claude works from the user's existing documents or creates new ones.